**Tutorial: creating a passthrough profile for EFS with the Python SDK**

Suppose Example Co buys API access from your platform, and you serve it through Claude Models on Google Cloud (Google managed) with Enterprise Frontier Safeguards (EFS, beta). Each end customer needs a user profile, and a customer who buys API access needs one created with `access_type` set to `passthrough`.

Ask four questions before running any code.

- *Does Example Co already have a user profile?* If so, skip creation and mark that profile as eligible.
- *Does it serve Claude to its own customers?* Then the customer eligibility rules apply, and you must follow them.
- *Are the people using your product unable to prompt the model?* Such products have their own EFS rules, which you follow during onboarding.
- *Does it need its own bucket?* Ask your Anthropic account team for the full steps first. You set its key and bucket on its profile through the data controls API, which is in beta. Expect a 400 error until Example Co has proved it owns the Google Cloud project holding them and Anthropic has approved it.

If every answer is no and Example Co is on Anthropic's eligibility list, create the profile with the list's ID and your default workspace's ID:

```python
import anthropic

client = anthropic.Anthropic()

profile = client.beta.user_profiles.create(
    name="Example Co",
    access_type="passthrough",
    policy_attestations={
        "efs_edc_20261119": {
            "type": "list",
            "eligibility_list_id": "elst_011CZkZEw1jJdr7oATSiWoB2",
        },
    },
    workspace_id="wrkspc_01JwQvzr7rXLA5AGx3HKfFUJ",
    betas=["platform-efs-attestation-2026-11-05"],
)

print(profile.id)
```

Java and PHP name the field `accessType`, while C# and Go name it `AccessType`. Send no requests for Example Co until the profile's `programs.efs.status` is `active`.